**Q: I just signed up for the Claude API and my account has no credits. Shouldn't there be some free starter credits or a trial period?**

An empty balance is expected. New Claude API accounts don't come with free credits, the API has no free tier, and there is no self-serve trial that you can switch on yourself.

You have three ways to get started. You can buy credits on the Billing page of the Claude Console (`platform.claude.com/spending/billing`), where the minimum purchase is $5 USD. If you subscribe to a Claude Max, Ultra, or Team plan, you can claim the monthly API credits that the plan includes. A company evaluating the Claude API for enterprise use can ask Anthropic's sales team about a trial.